A corporate associate is setting up an AI plugin for her group on the same day that a new acquisition begins. She wonders whether the first-time setup can also get the transaction started.

In the corporate-legal plugin of Anthropic's Claude for Legal, it can. The house cold-start, an interview that learns how the practice works and writes the practice profile that the other skills read, is run like this:

```
/corporate-legal:cold-start-interview
```

The same command accepts an optional flag for a deal kickoff:

```
/corporate-legal:cold-start-interview --new-deal
```

Because `--new-deal` is optional, she leaves it off when she wants only the house setup and adds it when a deal is being kicked off. The cold-start interview is the first thing to run in any Claude for Legal plugin.